**I'm pretty new to this. If I add the Excalidraw app to Claude, I assume I just get a fixed picture back that I can't change. Is that how it works?**

No, the result is meant to be interactive. With the official Excalidraw MCP app from the Claude marketplace, you ask Claude to create a diagram, and it makes one in a hand-drawn style using Excalidraw. The app's marketplace listing names two features that come with those diagrams: smooth viewport camera control and interactive fullscreen editing. The first concerns how the view of the drawing is moved, and the second means that the diagram can be edited in a fullscreen view.